**Code review: a one-line toolset entry in a Claude Managed Agents configuration**

The pull request adds an agent that reorganizes test fixtures inside a repository. Its tool list reads:

```json
{ "tools": [ { "type": "agent_toolset_20260401" } ] }
```

*Comment 1 (blocking).* This entry grants more than the task uses. With no further fields, `agent_toolset_20260401` turns on every one of its eight built-in tools, and two of them are `web_fetch` and `web_search`. The environment's `networking` setting may not cover the gap: among the `networking` choices, `limited` is the only one that restricts those two web tools.

*Comment 2 (suggested change).* The recommended starting point keeps the prebuilt tools, disables both web tools and makes `auto` the toolset's permission policy:

```json
{
  "tools": [
    {
      "type": "agent_toolset_20260401",
      "default_config": { "enabled": true, "permission_policy": { "type": "auto" } },
      "configs": [
        { "name": "web_fetch", "enabled": false },
        { "name": "web_search", "enabled": false }
      ]
    }
  ]
}
```

*Comment 3 (for later).* Should the agent one day need the web, leave both names listed in `configs` and flip `enabled` to `true` only for the tool the job calls for. Sites known in advance belong in `allowed_domains`. When the environment uses `limited` networking, add the same sites to the environment's `allowed_hosts` as well.

*Comment 4 (reply to the author).* The author asked whether the `_20260401` suffix could be dropped for tidiness. It is part of the type name and identifies the toolset version. The toolset is a static, versioned resource, and a change to the underlying tools produces a new version. Because of that, a reviewer can tell from the name exactly which tools this agent receives.